Why might a retry after a Claude refusal show up at the normal price? One cause is that the credited attempts were rejected with 400 errors and the application resent the original request with no credit token. The credit depends on the token, so leaving it out forfeits the cache read pricing while letting the request go through. This is the final, no-token step of recovery for fallback credit (beta, `fallback-credit-2026-07-01`), and it applies only when the refused response ran no server tools.